An office manager at a law practice wants Claude to speak up in Slack only when someone mentions it, across the entire workspace. Her colleague finds a setting that looks right in the Anthropic Terraform provider and adds it to the workspace resource. The update is refused.

The setting was `settings.reply_mode` on `anthropic_beta_claude_tag_slack_workspace`. It describes how Claude takes part in a channel, with four modes: `automatic`, `mention_only`, `always_awake` and `thread`. Although the workspace schema lists it, only a channel takes a reply mode. An update of a workspace that sends a value for it is refused, and an update that sends null changes nothing.

The fix is to take `reply_mode` out of the workspace's `settings`. A mode such as `mention_only` has to be stored on each channel where the practice wants it.